"Find recent breakthroughs in quantum computing, and show which results you relied on." A prompt like this, sent through the Claude API, asks for a search of the web and for citations as well. A developer does not need one tool for the lookup and another for the attribution. Both functions come from a single Claude Platform feature, the web search tool.